**How a self-serve Claude API customer changes the billing address**

A developer using the Claude API on a self-serve account (usage tiers 1-4) who needs a new billing address gets it by updating the payment method, since the address is tied to it. To do so, the developer opens the Claude Console, goes to Settings > Billing, and clicks the pencil icon located to the right of the current card number.